**When the Claude Code installer mentions memory after a killed install, and when it doesn't**

Only a Linux install that ends with exit code 137, the code for a process that received SIGKILL, gets the out-of-memory explanation from the Claude Code install script. The same code on macOS gets no such explanation, and neither does any other fatal signal. All of these cases still report that a signal terminated the `claude install` step, and they show the real exit code, through the line `Installation was killed before it could finish (exit code <N>)`.